Deciding who could bid on a part takes approval data, contact details and a point of comparison. Approval data comes from a Commodity | Approved | Notes table headed `### Approved suppliers`, recorded under `## Plant context` during `onboarding`. Names, contacts and category-matching vendors come from the ERP, whether NetSuite, Infor M3 or a vendor export. The comparison point is whichever supplier holds the current purchase orders, called the incumbent. Combining these three inputs produces the step 8 candidate list of the Claude for Manufacturing plugin's `supplier-quote-request` skill.